Background agents in Claude Code upgrade themselves to a new version in the background right after a Claude Code update, a behavior introduced in 2.1.206. Before that release, the user paid for a slow stale-session upgrade at the moment of attaching to the agent. Version 2.1.206 also changed the agents view so that Ctrl+X permanently removes a completed session.